# How to end a patch review reply in the Claude Security plugin

In the Claude Security plugin for Claude Code, a reviewer that checks a patch for a security finding closes its reply in a fixed format set by the plugin's patch review brief. These steps produce it.

1. List the concrete attack paths you found. Leave out any route that you examined and found closed, because a closed route is not a path.

2. Give each path a numbered line in this shape:

```
1 | <kind> | <the request and the code it reaches>
```

3. Fill `<kind>` with exactly one word. Use `opened` when the change itself opens the path, `still_reachable` when the finding's exploit can be reached by another route, and `set_aside` when the path is pre-existing and unrelated to the finding.

4. If a description has to mention a credential, point to its file and line. Its value must never appear.

5. Finish with the count as the very last line:

```
PATHS: <how many>
```

When you found no attack path, write no numbered line and end with this:

```
PATHS: 0
```

A single exception removes the count. If the `STAGED` command is refused before the script runs, you have not seen the change under review. In that case give no `PATHS:` line at all, and state that the call was refused.